A hotel group's agent works a legacy front-desk program with mouse and keyboard. On Amazon Bedrock with Claude Sonnet 5.5 it runs fine, but the identical request on Google Cloud fails:

```
'claude-sonnet-5-5' does not support tool types: computer_20251124.
```

The older computer-use tool type, `computer_20251124`, returns a 400 in these cases:

- Claude Sonnet 5.5 on the Claude API and Google Cloud (Amazon Bedrock still accepts it for this model)
- Claude Opus 5.5 on the Claude API
- Claude Opus 5.6 and Claude Sonnet 5.6, Amazon Bedrock included

The Bedrock deployment would therefore hit the error too once it moves to a 5.6 model. Wherever the 400 appears, the `tools` entry should be declared with the replacement type:

```json
{"tools": [{"type": "computer_toolset_20260801"}]}
```